Configurable flags and lighter-touch are two of the supervision styles that govern handoff memos from the `/semester-handoff` skill in the legal-clinic plugin of Anthropic's claude-for-legal repository. With configurable flags, each memo carries "CHECK WITH [PROFESSOR] BEFORE RELYING"; the professor reviews informally, and checking in is the student's responsibility. With lighter-touch, memos carry the standard AI-assisted label, and the professor reviews them through the clinic's existing structure.